**Admin added a connector while my thread was open. Claude said nothing. Do I have to start over?**

No. Claude Tag connectors, which extend Claude's reach from Slack into your organization's systems, are enforced on each request, so one added mid-thread already works in your running thread. The silence is expected: Claude doesn't announce a new connector in an existing thread. To put it to work there, reply in the thread and ask Claude to use the service by name. Starting a new top-level thread is what you need when skills, plugins, or custom instructions changed, because a thread locks those in when it starts.